`allowedEgressHosts` is the agent egress allowlist of Claude Desktop on third-party (3P), and it controls what the agent's web-fetch and shell tools can reach. When sandbox web access is configured, the perimeter firewall must also allow the hosts in this key, because a host that the key allows stays unreachable if the firewall blocks it. For `$packageManagers`, the in-app **Egress** section lists each host. If public web pages are open to Web Fetch, the firewall also has to allow the websites that Claude should open.